**Worked Example: Reviewing a Result Against the Sample API Prompt**

Suppose a developer has given Claude Code the sample user-management REST API prompt from Anthropic's guide "Scaling agentic coding across your organization" and now wants to check the result against it.

She starts by counting deliverables, since the prompt expects eight: the complete Express.js application with all endpoints, a PostgreSQL schema with setup scripts, a comprehensive test suite, Swagger/OpenAPI documentation, a README with setup instructions and API usage examples, Docker configuration, example environment configuration files, and a Postman collection for API testing.

Next she sends `POST /api/auth/register` a badly formed email address. The prompt requires regex-based email format validation, and it shows the error shape to return, so she can compare the response with this template:

```
{
  "success": false,
  "error": {
    "code": "VALIDATION_ERROR",
    "message": "Invalid input provided",
    "details": [
      {
        "field": "email",
        "message": "Email format is invalid"
      }
    ]
  }
}
```

The other four validation requirements each suggest a further trial: a missing required field, a value of the wrong type or length, an email that is already registered, and a password confirmation that does not match. A valid request should instead return `success` set to `true`, along with `data` and `message`.

Her last stop is the test suite. The prompt calls for unit tests of all service functions and integration tests of all API endpoints, with test data factories for consistent test setup. It requires both positive and negative test cases, as well as authentication and authorization scenarios. The coverage figure she looks for is the stated minimum of 90%.